Dispatchers using a freight-scheduling assistant report that very long chats suddenly lose track of earlier loads. The logs show only successful calls. The Java service behind it asks Claude for brief replies, with a small output limit on every request, and has automatic summarizing enabled.

The small limit is the likely cause. With threshold compaction, the beta Messages API feature enabled by the header `compact-2026-01-12` and a `compact_20260112` edit, the request's `max_tokens` caps the summary as well as the reply. When the limit is too low, the summary can be cut off or missing, and the API returns no error, which is why the logs look clean.

The fix is to raise the limit: `maxTokens` in the Java and PHP SDKs, `MaxTokens` in C# and Go, `max_tokens` in Python. On Claude Opus 5.6, set it to at least 16,000.